**I've never written any code, so I've always assumed building a real software product is off the table for me. Doesn't Anthropic's guide for founders assume you're an engineer?**

That assumption runs against what the guide says. Anthropic's "The Founder's Playbook: Building an AI-Native Startup," written about startups in 2026, opens by stating that AI is reshaping how startups are built. Its first example describes people in your position: founders who have never written a line of code are, according to the Playbook, shipping production applications today. It makes a related claim about company size. In Anthropic's words, "the lean 10-person unicorn has gone from scrappy underdog story to deliberate plan of action," meaning that a very small team is now something founders plan for on purpose.